Anthropic's Rate Limits API is one part of the Claude Platform Admin API, and it both reads and writes. For reading, it returns the rate limits configured for an organization and for the workspaces inside it, which is the same information the Claude Console presents on its Rate limits page. For writing, it sets a workspace's rate limits and clears them. Its endpoints need Admin API credentials.